A bike-share operator's platform team turned on a per-node DNS cache across its GKE cluster. Now a developer is preparing the values file for a station-rebalancing agent whose commands fetch web pages, and asks whether that cache matters.

It does. On GKE, the sandboxes chart of self-hosted Claude Managed Agents needs one more line in `cma-values.yaml` for two DNS setups. The team's setup is NodeLocal DNSCache, which requires an upstream address. Print it first:

```bash
kubectl -n kube-system get svc kube-dns-upstream -o jsonpath='{.spec.clusterIP}'
```

Then add this line, with the printed value in place of `<address>`:

```yaml
gke: {dns: nodeLocalCache, kubeDnsUpstreamIP: <address>}
```

The other setup is Cloud DNS for GKE, which Autopilot clusters use. It takes a shorter line with no address:

```yaml
gke: {dns: cloudDns}
```

Add the line that matches the cluster before running `helm install` for the sandboxes chart.